# Design note: when plugin changes reach a running Claude Code session

Changing a plugin and loading that change are separate steps in Claude Code. The command that loads changes into a running session is `/reload-plugins`. Who runs it depends on where the change came from.

## Changes you make in the `/plugin` panel

On the **Installed** tab, a plugin's details menu gives you **Disable plugin** or **Enable plugin**, **Update now**, and **Uninstall**. If you close the panel while changes you made in it are pending, Claude Code runs `/reload-plugins` on your behalf.

The automatic reload has a guard. When reloading would invalidate the prompt cache, Claude Code shows a warning and the changes remain pending. Running `/reload-plugins --force` overrides the guard and applies them.

## Changes that arrive from claude.ai

In terminal sessions on Claude Code v2.1.273 or later, the **Installed** tab also lists plugins synced from your claude.ai account. Control of these is split between two places. Enabling and disabling happen on the tab, unless your organization marked the plugin as required. Removing one means turning it off on claude.ai.

When Claude Code syncs an added or removed plugin into an interactive session, that session can display:

```text
Plugins changed. Run /reload-plugins to activate.
```

Here the timing is yours. Run `/reload-plugins` in that session to load the change right away, or do nothing and let it load the next time you start Claude Code.